**Q: `CLAUDE_CODE_DISABLE_1M_CONTEXT=1` is set in my environment. What happens when a Claude Code session reaches 200K, and can I get more room with `/autocompact 500k`?**

With that variable set, Claude Code treats models that default to the 1 million token window (Fable models, Sonnet 5 and later, Haiku 5.5, and Opus 4.7 and later) as 200K models. If auto-compaction is on, the session compacts the conversation at the 200K boundary. If it's off, the session stops there with the context-limit error instead of compacting.

`/autocompact 500k` won't buy more room. The auto-compact window, meaning how full the context can get before compaction, is capped at the model's context window, which Claude Code treats as 200K while the variable is set. Any value above 200K leaves the hold in place.